Residents ask a city's recycling chatbot, built on `claude-sonnet-5-6`, which bin an item belongs in. The app already holds the holiday collection calendar when a chat opens, while the sorting rules are looked up only after a question arrives. Its developer wonders whether attributed answers need two separate mechanisms.

One block type covers both cases. The Claude Messages API accepts `search_result` blocks, which package your text with a source and title for citation, in two places. Pre-fetched content like the calendar goes directly in a user message, next to the question:

```json
[
  {
    "type": "search_result",
    "source": "https://example.com/calendar",
    "title": "Holiday Collection Calendar",
    "content": [{ "type": "text", "text": "Pickup moves one day later after public holidays." }],
    "citations": { "enabled": true }
  },
  { "type": "text", "text": "When is my glass collected this week?" }
]
```

The sorting rules go inside a tool result returned by a custom lookup tool. There, once any block in the `tool_result` content array is a `search_result`, all blocks must be, or a validation error comes back. Assistant messages containing search results are rejected.